# Decision guide: should a Claude Managed Agents agent run on a schedule?

A scheduled deployment in Claude Managed Agents starts sessions of an agent on a cron schedule. Anthropic's launch-your-agent skill applies one test before creating one.

**Does the job repeat on a clock?** A weekly digest, a nightly sync and a market-hours poll all pass. If the work is on-demand or driven by events, the skill skips the deployment and finishes with a launch script or webhook trigger instead.

**Can the schedule be written as cron?** Schedules use 5-field POSIX cron, have minute granularity, take an IANA timezone and follow wall-clock daylight saving time. An organization can have at most 1,000 scheduled deployments.

**Will the kickoff text work on every run?** The deployment's `initial_events`, the events that start the agent's work, are replayed verbatim each time. Wording such as "today" or "the last N days as of this run" is correct, and a literal date is not. The skill's API reference says to re-read the text for hard-coded dates before sending it.

When all three answers are yes, send `POST /v1/deployments?beta=true` (or use `ant beta:deployments create`) with `name`, `agent`, `environment_id`, `initial_events` and a `schedule`:

```json
"schedule": {"type": "cron", "expression": "0 7 * * 1", "timezone": "America/Los_Angeles"}
```

The response contains `schedule.upcoming_runs_at`, which is worth reading back to confirm the timing. The same body can also carry `vault_ids`, memory, file or GitHub `resources`, and a `budget`. That budget has the shape of a session budget, with `amount` in whole US cents as a string, and it applies to each run separately.